**The tool set of the Dynatrace MCP Server (deprecated)**

Eighteen tools appear on the Claude marketplace listing for the Dynatrace MCP Server, a plugin for reaching Dynatrace observability data that is now deprecated and no longer maintained. The listing gives the tools as a single list of names. They are easier to remember when sorted into four groups by what their names have in common.

The first group concerns DQL, one of the two routes through which the plugin accesses data, the other being Dynatrace Intelligence. Four tools carry DQL in their names: `verify_dql`, `execute_dql`, `generate_dql_from_natural_language` and `explain_dql_in_natural_language`. The last two are a pair by name, one going from natural language to DQL and the other from DQL to natural language.

Six tools form the lookup group, which covers environment and observability data. Three of them begin with "list": `list_problems`, `list_vulnerabilities` and `list_exceptions`. Two begin with "get": `get_environment_info` and `get_kubernetes_events`. The sixth is `find_entity_by_name`.

A third group shares the name Davis. It consists of `chat_with_davis_copilot`, `list_davis_analyzers` and `execute_davis_analyzer`.

The remaining five tools sit outside the query groups. Three of them send something: `send_slack_message`, `send_email` and `send_event`. The other two are `create_dynatrace_notebook` and `reset_grail_budget`.

Counted together, four DQL tools, six lookup tools, three Davis tools and five others account for all eighteen names. Every one of them belongs to the deprecated package.